A small-business dashboard showed foot-traffic charts reliably until its developer added a market-data server to the same request. The model (`claude-opus-5-6`) and the header are unchanged, yet text now appears where charts were.

The MCP connector, which connects the Messages API to remote Model Context Protocol (MCP) servers, delivers tool images in beta with `mcp-client-2026-11-21`, but the request's contents and the account's settings can affect that. The API may leave images out when:

- the request includes a tool or MCP server that the API recognizes as a health or finance service
- the request turns on tool result clearing
- the organization or workspace uses customer-managed encryption keys, Access Transparency or zero data retention

The new server is the likely suspect under the first item; a trial request without it would test that. Since a `text` block replaces any omitted image, the dashboard should check each block's `type` before rendering.